**Surely a block type designed for citing has citing turned on out of the box? I was going to drop the `citations` field from my `search_result` blocks to keep payloads tidy.**

Keep it. In the Claude API, citations on search result blocks are disabled by default, so a block with no `citations` field has them switched off. The field is an object holding a boolean named `enabled`, and you must set it explicitly:

```json
"citations": {"enabled": true}
```

Apply it uniformly, too. All search results in a single request must share the same setting, which means one request cannot contain some `search_result` blocks with citations on and others with citations off. Trimming the field from only a few blocks would create exactly that mix, because the trimmed ones fall back to disabled.